An airline's operations engineer maintains a checker that compares the cost codes in the company's ledger with the labels on claude.ai projects. It must report mismatches without altering anything, and it must cope with projects that nobody has labeled.

Those labels are project tags, and the Admin API (beta, for eligible Claude Enterprise organizations) reads them with a retrieve call, useful both for confirming a change and for looking before making one. In the Python SDK:

```python
import anthropic

client = anthropic.Anthropic()

project_tags = client.beta.organization.apps.projects.tags.retrieve(
    "claude_proj_01KGp4eZNug9ri4kE35RSppq"
)

for key, value in project_tags.tags.items():
    print(f"{key}: {value}")
```

What comes back is the same `project_tags` object that setting tags returns. An untagged project has `tags` equal to `{}`, so the loop prints nothing. The Enterprise Admin API key needs `read:project_tags` for `GET` requests.